A vinyl record marketplace turns sellers' free-text listings into JSON with structured outputs, the feature that holds a response to a schema. Its schema marks the pressing year as `nullable`, and its handler parses every reply immediately. Both habits are risks on Claude Opus 5.6.

First, Claude Opus 5.6 returns a 400 error for most keywords that aren't part of JSON Schema. `nullable` is one, and it should be removed or replaced even if Claude Opus 5.5 accepts it.

Second, in rare cases a response doesn't match the schema and can carry the stop reason `schema_enforcement_failed`, which Claude Opus 5.5 doesn't return. Amazon Bedrock returns an error in its place. The handler should read the stop reason and deal with failures before parsing.

Both changes also cover strict tool use, where the stop reason should be checked before the tool call is run.